**Detailed prompt, pre-built plugin or custom Claude plugin: how to choose**

A team that wants Claude to follow its process has three options. Two of them involve a plugin, meaning a group of files that can teach Claude a specific job by encoding methodology, workflows and tool connections in some mix of skills, connectors and sub-agents. Plugins are offered on the paid plans (Pro, Max, Ultra, Team and Enterprise).

**Option 1: detailed instructions in the prompt.** Claude can handle many workflows this way. The cost is that someone restates the criteria, the sources and the output format in every session, and the result might vary with who writes the instructions.

**Option 2: a pre-built plugin.** Anthropic publishes plugins for common roles such as Sales, Finance and Legal. Adding company context to one can tailor it to the team.

**Option 3: a plugin built from scratch.** Choose this when one of these holds:

- No existing plugin covers the specifics of the workflow, and customizing one doesn't close the gap.
- The team wants its standards, judgment calls and process docs packaged so everyone works from one playbook.
- The work needs Claude to pull a particular combination of data sources, apply particular criteria and produce a particular deliverable.

A custom plugin turns the process into skills anyone on the team can run, such as `/renewal-score Meridian Health` or `/due-diligence`, with consistent quality whether a senior rep or a new hire runs it.

**A follow-up choice: sub-agents.** These specialized helpers are worth considering if the workflow draws on several tools at once, or if a long-running task regularly hits context limits by processing too much in one pass. They let Claude divide the work among separate context windows.